The pdf skill in Anthropic's GitHub repository anthropics/skills lives at `skills/pdf/SKILL.md`. A skill is a folder of instructions, scripts and resources that Claude loads dynamically for specialized tasks. Alongside its Python examples, the pdf skill covers four command-line tools: pdftotext and pdfimages, which both come from poppler-utils, then qpdf, and finally pdftk, which is marked "if available".

```bash
pdftotext input.pdf output.txt
pdfimages -j input.pdf output_prefix
qpdf --empty --pages file1.pdf file2.pdf -- merged.pdf
pdftk input.pdf burst
```